Spotify's Claude-based background coding agent verifies its own work before it sends a pull request. The verification process consists of running formatting, linting, builds and tests, with the aim of ensuring that the changes are valid, shippable code. Anthropic's case study on Spotify and the Claude Agent SDK says this reduces manual review and repetitive engineering work.